Auto mode in Claude Code keeps a user's permission rules in force: they still fire before the classifier that screens each tool call. The exception is any allow rule broad enough to grant arbitrary code execution, for example:

```
python:*
```

Rules like this are set aside while in auto mode, since they would let commands skip the classifier entirely. Settings files aren't modified, and the rules apply again the moment the user switches to another mode.